**Replace or merge: how Agent SDK sessions get their environment**

A Claude Agent SDK session runs in a Claude Code subprocess, and by default that subprocess inherits your environment, whether you write TypeScript or Python. Once you supply variables of your own, the two SDKs part ways. Python layers your entries on top of what was inherited, with yours winning any conflict. TypeScript discards the inherited set and uses only what you passed. The field behind both behaviors is `env`, found on `Options` in TypeScript and on `ClaudeAgentOptions` in Python.

```typescript
// TypeScript: env replaces the environment, so inherited values are copied in
const options = {
  env: { ...process.env, ANTHROPIC_BASE_URL: "https://gateway.example.com" },
};
```